Last time Leo asked for a bug review of his mobile app, he spent an afternoon sorting real problems from false alarms. His workaround is to open a second chat and ask it to argue with the first.

A dynamic workflow in Claude Code can build that second opinion into the process. Because a workflow moves the plan into a JavaScript script, it can apply a repeatable quality pattern and not merely run more agents. One pattern has independent agents adversarially review each other's findings before they are reported. Another drafts a plan from several angles and weighs the drafts against each other. Either gives a more trustworthy result than a single pass.

Leo can ask Claude to write a workflow in which the findings are challenged by independent agents before he sees them. Pro users enable Dynamic workflows in `/config` first.